**Q: New model, new SDK major version, new API version. Does `/claude-api migrate` cover all three?**

No. Claude Code's bundled `/claude-api` skill has a separate subcommand for each job.

- `/claude-api migrate` updates your existing Claude API code to a newer model. It predates Claude Code v2.1.221.
- `/claude-api upgrade` moves your project's Anthropic SDK to a new major version and updates your code for that version's breaking changes. It needs v2.1.236 or later.
- `/claude-api api-version` updates your Claude API code for a newer API version, then switches your requests to that version. It needs v2.1.307 or later.

Type the one that you need at the Claude Code prompt. To have all three available, use Claude Code v2.1.307 or later.